**Who hosts what in Claude Managed Agents? I'm drawing an architecture diagram and don't know how many boxes I need.**

Draw two boxes for execution. The first is Anthropic's orchestration layer, which runs the agent loop. The second is a container that Managed Agents provisions for each session (a session is one run of an agent). That container is the agent's workspace, and the agent's tools execute there: bash commands, file operations and code.

Your application sits outside both boxes. It creates the agent config, starts sessions, receives streamed events, and sends in user messages and tool results. Because containers are provisioned per session, label the second box "one per session." Managed Agents is in beta, and the SDK sets the `managed-agents-2026-04-01` header on agent and session calls automatically.